A developer running a code-review bot on the Claude API wants a smaller bill, so she lowers the response length limit in her requests and expects Claude to write more tightly. Reviews now stop halfway through a sentence.

The setting she changed is `max_tokens`, the cap on how many tokens a response may contain. It works as a backstop against overlong output and was never a way to tune cost. The model does not see the value, so it cannot plan a shorter answer around it. When a response reaches the cap, it is cut off mid-thought and comes back with `stop_reason: "max_tokens"`.

She should restore a generous `max_tokens` and shorten the reviews through controls that shape the work itself. An exact output shape in the prompt trims the visible text, and the effort parameter trims reasoning on models that expose it.